CreateSession (`POST /v1/sessions`) starts a new session in the Claude Managed Agents beta, but it depends on an agent that already exists. That makes it the second step of a flow. The first is CreateAgent, which stores a saved agent configuration:

```
POST /v1/agents      CreateAgent (first)
POST /v1/sessions    CreateSession (second)
```

On session create, the `agent` field points to the saved agent. A bare ID string such as `agent="agent_abc123"` selects that agent's latest version.